Keep-tail compaction is a beta pattern on Claude Platform's Messages API, also described as compaction that keeps recent turns. It uses on-demand compaction, in which a request asks the Claude API to summarize messages, but applies it only to the older part of a conversation. The most recent turns are not summarized. They follow the summary word for word in the next request. The pattern suits conversations where Claude needs the exact text of the last few exchanges.